An on-call engineer watches a busy Claude Managed Agents session and cares only about work that has not ended. Her script downloads every thread and then drops the finished ones with a hand-written filter.

The beta List Session Threads endpoint (`GET /v1/sessions/{session_id}/threads`) can filter for her. Its optional `statuses[]` query parameter returns only threads that have one of the statuses she names. The values, of type `BetaManagedAgentsSessionThreadStatus`, are `"running"`, `"idle"`, `"rescheduling"` and `"terminated"`. To ask for several, she repeats the parameter:

```bash
curl -G https://api.anthropic.com/v1/sessions/$SESSION_ID/threads \
    -d 'statuses[]=running' \
    -d 'statuses[]=idle' \
    -d 'statuses[]=rescheduling' \
    -H 'anthropic-version: 2026-10-21' \
    -H 'anthropic-beta: managed-agents-2026-04-01' \
    -H "Authorization: Bearer $ANTHROPIC_API_KEY"
```

Leaving `statuses[]` out returns threads of every status.